Finding out who is on call, acknowledging a page, declaring a new incident, triaging incidents and keeping track of follow-ups are all tasks that the Claude marketplace attributes to one integration: the incident.io connector. Its entry phrases them as "Declare and triage incidents, ack pages, check who's on call, and track follow-ups", where "ack" is short for acknowledge.